Claude Code is not covered under HIPAA readiness, the arrangement that lets an organization with a signed Business Associate Agreement (BAA) process protected health information (PHI) through supported Claude API features. The Claude consumer products are excluded as well. Those products are the Claude Free, Pro, Max, and Ultra plans, and none of the four falls within the arrangement.